The `ending_date` query parameter of Get Chat Project Usage in the Claude API (Claude Enterprise, `read:analytics` scope) sets the exclusive end of a date range as a UTC date in YYYY-MM-DD format. It is valid only with `starting_date`. The value can be at most 366 days after `starting_date` and at most today. If omitted, it defaults to today, which is resolved once when the first page is served and reused for the rest of the pagination sequence.

```
GET /v1/organizations/analytics/apps/chat/projects?starting_date=2026-03-01&ending_date=2026-04-01
```